**Running a shell command as a background session in Claude Code**

To run a shell command in a background session that can be attached to and detached from, Claude Code users gained two routes in version 2.1.154. One is the command line, using `claude --bg --exec '<command>'`. The other works inside the agents view opened by `claude agents`, where the user types an exclamation mark followed by the shell command:

```
! <command>
```